# `.mcp.json` Compared with Inline `mcpServers`

A Claude Code plugin that bundles Model Context Protocol (MCP) servers, which supply tools for external services, can declare them in two places. The mcp-integration skill in the plugin-dev toolkit gives an example of each.

**Dedicated file (recommended).** The file `.mcp.json` sits at the plugin root. In the skill's example, the server name is a top-level key, and its settings are `command`, `args` and `env`:

```json
{
  "database-tools": {
    "command": "${CLAUDE_PLUGIN_ROOT}/servers/db-server",
    "args": ["--config", "${CLAUDE_PLUGIN_ROOT}/config.json"],
    "env": {
      "DB_URL": "${DB_URL}"
    }
  }
}
```

**Inline field.** In `plugin.json`, a server entry of the same kind moves one level down, under `mcpServers`, beside the plugin's `name` and `version`:

```json
{
  "name": "my-plugin",
  "version": "1.0.0",
  "mcpServers": {
    "plugin-api": {
      "command": "${CLAUDE_PLUGIN_ROOT}/servers/api-server",
      "args": ["--port", "8080"]
    }
  }
}
```

| | `.mcp.json` | `mcpServers` in `plugin.json` |
|---|---|---|
| Position of server names | Top-level keys | Nested under `mcpServers` |
| Stated benefits | Clear separation of concerns, easier maintenance | Single configuration file |
| Suited to | Multiple servers | Simple single-server plugins |
| Marked as recommended | Yes | No |

Both examples begin their `command` path with `${CLAUDE_PLUGIN_ROOT}`. Every MCP configuration in a plugin supports environment variable substitution, whichever file holds it, and this variable expands to the plugin directory. The skill says always to use it for portability. In the `.mcp.json` example it appears twice, once to locate the server executable and once, inside `args`, to locate `config.json`.